The "executive assistant" at PwC is what partner Ussama Baggili calls a tool his team built in Claude Code. He told Anthropic in a customer Q&A that it came from packaging the firm's proposals and offerings into a systemized way of working with Claude skills and Claude plugins, and he described the result as essentially an executive assistant. By his account, he can pass it any question, and in minutes it produces a deck with PwC's branding, diagrams, workflows and content.